# Code-Based Grading for Generated Code

An evaluation of an AI model that writes code has to ask more than whether the answer makes sense. A response can read sensibly and still fail to parse, or it can arrive wrapped in explanation when only code was wanted. Code-based grading, taught in the Claude Academy course "Claude with Google Cloud's Vertex AI", closes that gap by verifying that the generated code has valid syntax and follows the correct format.

## Three criteria

The course's prompt evaluation judges each response against three criteria:

| Criterion | What it requires | Checked by |
|---|---|---|
| Format | Only the requested code type (Python, JSON or Regex) is returned, without explanations | Code grader |
| Valid Syntax | The code parses correctly as the intended language | Code grader |
| Task Following | The response directly addresses what was asked and is accurate | Model grader |

The code grader is ordinary program logic that tries to parse the output. The model grader is the part of the evaluation in which a model assesses the response. Format and Valid Syntax belong to the first, and Task Following belongs to the second. Neither covers all three criteria alone; used together, they provide a comprehensive evaluation.

## One score from two graders

Each test case ends up with two numbers, one per grader. The simple approach in the course is to average them, which treats content quality and technical correctness as equally important. That even split is a starting point. You can adjust the weights according to what matters more in your specific use case.